# Comparison: Hosted on Azure and Hosted on Anthropic, from a data handling view

Claude in Microsoft Foundry comes with two hosting options. The table compares their terms and two of Anthropic's arrangements: legacy zero data retention (Legacy ZDR) and HIPAA readiness.

| Topic | Hosted on Azure | Hosted on Anthropic |
|---|---|---|
| Anthropic's data use terms | Apply | Apply |
| Microsoft's terms for using Foundry | Apply | Apply |
| Legacy ZDR | Available on request | Available on request |
| Business Associate Agreement (BAA) with Anthropic, for HIPAA readiness | Required | Required |
| HIPAA configuration on the Azure subscription, for HIPAA readiness | Required | Required |
| BAA with Microsoft, for HIPAA readiness | Required | Not a listed condition |

The Microsoft BAA is the one row that differs.

Anthropic's data use terms are the Commercial Terms of Service and the Data Processing Addendum. A customer whose negotiated Anthropic agreement covers Foundry consults that agreement instead.

"Available on request" has limits. Legacy ZDR is for eligible customers only and needs Anthropic's approval, and the request goes to the Anthropic account team or the Microsoft seller. It extends to the features marked as eligible in Anthropic's feature eligibility table, and it has its own list of exclusions. Whether Foundry offers an eligible feature is a separate check against Foundry's feature support list.

For organizations handling protected health information (PHI), the right arrangement under either option is HIPAA readiness, with no need to add Legacy ZDR. Claude Code through Microsoft Foundry falls outside HIPAA readiness, so PHI must stay out of those sessions. Review the other HIPAA readiness exclusions before sending any PHI.